**Decision guide: combining citations with other Claude API features**

Citations return the document passages behind Claude's claims. Use this guide when planning a Messages API request that needs them together with something else.

**You need prompt caching, token counting or batch processing.** Go ahead. Citations work with all three.

**You need output that conforms to a JSON schema.** Choose between the two features. Structured outputs, requested through `output_config.format` or the deprecated `output_format`, are incompatible with citations. If any user-provided `document` or `search_result` block has citations enabled and either parameter is present, the API responds with a 400 error. The conflict is structural: citation blocks are interleaved with text, which a strict schema does not allow.

**You are tempted to request JSON through the prompt.** Avoid it. An instruction like "Return only a JSON object, no other text." in a system or user prompt causes no error, but the answer might include few or no citations.

**You need fields and evidence for each one.** Keep citations on, prompt Claude for one line per field in the form "field: value" with a citation for each line, and convert those lines into structured data in your code.

**You need to give Claude metadata about a document.** Put it in the document block's `context` field, as text or stringified JSON, since `title` is limited in length. Both fields are optional and are passed to the model without becoming citable. If the metadata itself must be cited, include it in the `source` content.